**If I ask Claude Code to notify me when my other session is idle, won't that interrupt it and burn tokens over there?**

Not when the request travels alone. Claude subscribes through the `notify_when_idle` input of the `SendMessage` tool, and it can use that input in two ways. Used by itself, the subscription starts no turn and spends no tokens in the watched session, and if that session is idle already, the notice comes back immediately. Used together with a message, the order changes: Claude Code delivers the message first, and the notice follows later. Idle means the session finished a turn with nothing queued. Idle notices need Claude Code v2.1.236 or later in both sessions, and both must be on the same machine.